Webhook Server and Recording Pipeline are the two examples that the `build-zoom-rest-api-app` skill, in the partner-built Zoom plugin for Claude, offers for event-driven Zoom integrations. Webhook Server (`examples/webhook-server.md`) is an Express.js server with CRC validation. Recording Pipeline (`examples/recording-pipeline.md`) downloads recordings automatically, using webhook events to drive the downloads.